The budget ran out before a developer could test everything on a museum audio-guide assistant, which answers visitors' questions through the Claude API. He measured caching and a shorter prompt, and never got to a different model. His summary describes the two experiments and stops, so the curator reading it would assume no further speed is available.

Leaving out what wasn't tried is a failure mode in reporting Claude API latency work. A sound report states which options remain untested.

He can repair the summary with two parts: "What was tried", listing the options looked at and what happened with each, and "What's left, and the next step". Each change also gets a tag: *measured* (timed, and checked on the project's eval of answer quality), *proposed*, or *quality not checked* (timed at most). The model change appears as *proposed*, provided it bears on the curator's decision.